**Q: So what happens if I'm set up as a non-lawyer and tell the legal-hold skill that no attorney has looked at my hold yet?**

The skill, from the litigation-legal plugin in anthropics/claude-for-legal, has Claude generate a 1-page brief for you to bring to an attorney. It covers the matter and trigger, the proposed scope and custodians, the forum-specific preservation rule that was researched, known spoliation exposure, what could go wrong (too broad or too narrow), and what to ask the attorney. If you need to find a lawyer, the skill names your professional regulator's referral service as the fastest starting point: the state bar in the US, the SRA/Bar Standards Board in England & Wales, the Law Society in Scotland, NI, Ireland, Canada or Australia, or your jurisdiction's equivalent.